**Q: If Claude draws something clickable in Claude Desktop on 3P, will I always get a confirmation before a link opens? I used to.**

Not always anymore. From version 19.28495.1 of Claude Desktop on third-party (3P), when you click in a drawing, the drawing can open a web link without asking you. The link's address can carry text from the conversation to that site.

The app still asks first if there was no click, and it asks for some links, such as one with an address of about 150 characters or more. What you remember matches versions before 19.28495.1, which ask about every link in a drawing, except in a project chat. Administrators can turn drawings off by adding `mcp__visualize__show_widget` to `disabledBuiltinTools`.